**Q: For the parties question in the litigation-legal demand intake, I take it the counterparty's name isn't enough and it also wants to know who'll really be reading. True?**

True. The demand-intake skill in Anthropic's claude-for-legal repository captures four things about the parties. The sender is the user's company, including the specific entity if the company is multi-entity. The recipient is the counterparty, recorded by name, entity and address. The recipient audience is whoever actually reads the letter, such as the GC (general counsel), the CEO, an individual or in-house legal. The relationship is one of these values:

```
customer | vendor | ex-employee | competitor | third-party | other
```